**Answering questions in the peek panel**

The peek panel (`Space` on a row) in Claude Code's agent view, a research preview opened with `claude agents`, handles two kinds of question. For a question with predefined choices, it lists them by number: with the reply input empty, press a choice's number to fill it in, then `Enter` to send, or type your own answer instead. For a question without predefined choices, type your answer. If the empty input shows a suggested reply, `Tab` fills it in so you can edit it before sending.